**`--google-cloud-location`**

`--google-cloud-location` is the `ant` CLI flag for the location setting of Claude Models on Google Cloud (Anthropic managed). The matching environment variable is `ANTHROPIC_GOOGLE_CLOUD_LOCATION`. When the location is not set, it is `global`, and `global` is the value to keep. The location is one of the inputs from which the base URL is derived, and it is separate from where inference runs.